**`CreateZoomVideoSDKObj()`**

`CreateZoomVideoSDKObj()` is the entry point of the Zoom Video SDK for Linux, as the Zoom plugin's video-sdk skill presents it. The function returns a pointer to the `IZoomVideoSDK` singleton. Once that object exists, `initialize()` must be called before any other SDK operation, and it takes a `ZoomVideoSDKInitParams` structure.

```cpp
IZoomVideoSDK* video_sdk_obj = CreateZoomVideoSDKObj();

ZoomVideoSDKInitParams init_params;
init_params.domain = "https://zoom.us";

video_sdk_obj->initialize(init_params);
```